**My Rust program has no API key in its environment. Where does the Anthropic SDK look for credentials?**

When neither `ANTHROPIC_API_KEY` nor `ANTHROPIC_AUTH_TOKEN` is set, the builder's `build` method in the Anthropic Rust SDK (anthropics/anthropic-sdk-rust) checks three places and uses the first credential it finds:

1. The profile named by `ANTHROPIC_PROFILE`.
2. A workload identity, configured through environment variables.
3. The active profile, where `ant auth login` saves your login by default. `ant` is Anthropic's command-line tool.

The search is skipped if you set a credential on the builder. It is also skipped if an `authorization`, `api-key` or `x-api-key` header is set with `default_header` or in `ANTHROPIC_CUSTOM_HEADERS`.